**If I push my own tool result in PHP, won't Claude end up seeing two results, mine and the runner's?**

It won't. In the beta tool runner of Anthropic's PHP SDK, calling `pushMessages()` flags the conversation state as mutated, and the runner then skips its automatic append for that turn. Your version replaces the one the runner would have added.

This is also the intended way to add a field such as `cache_control`, the marker that enables prompt caching. The PHP runner has no callback for changing the `tool_result` block it generates, which is the block that carries a tool's output back to Claude. You build that block yourself with the extra field and push it along with the assistant message. The skip applies per turn, to the turn in which you called `pushMessages()`.